**Q: We're a small team with no MDM or anything similar, and we just stood up an LLM gateway. Can developers connect Claude Code to it themselves, and what do I send them?**

Yes. Without a way to distribute managed settings, give each developer these values to set on their own machine:

- The gateway URL
- Their personal credential
- The name of the variable that holds the credential: `ANTHROPIC_AUTH_TOKEN` if the gateway takes a bearer token, or `ANTHROPIC_API_KEY` if it reads the `x-api-key` header
- Any conditional variables that your setup needs, with their values

Afterward, have a developer open the **Status** tab of `/status` in Claude Code. A base URL line, such as `Anthropic base URL`, should show the gateway address.